A developer on Amazon Bedrock who wants new Claude models and features sooner, and who wants a wider set of Claude API betas, gets both by migrating to Claude Platform on AWS. Access there typically arrives the same day a release reaches the Claude API. "Typically" matters, because certain feature limitations still exist on the platform. Beta features pass through when the request carries the `anthropic-beta` header, and more of them are reachable this way than on Bedrock.